Watching his Claude usage closely during exam season, a history teacher named Walt formed a theory. He guessed that quick questions fired off from the buttons on his Android home screen might not be counted, and he planned to route his photo and voice requests through them.

The plan won't save anything. Those buttons belong to the Claude Android widget, available on Android 8.0 Oreo and above, and all interactions started through the widget count toward the user's usage limit. The rule covers each of the three buttons: the main chat button with Claude's spark icon, the camera button that opens the camera in a new chat, and the microphone button that begins voice dictation. Walt can still use the widget for its one-tap access from the home screen, and he should include those chats when he thinks about his limit.